The review-reputation skill in Anthropic's small-business plugin has an example report that draws on more than public reviews. For the sample business Okonkwo Mechanical, it counts 14 Google reviews from an export, 6 Yelp reviews read from the web, 2 PayPal disputes, 9 HubSpot tickets and 11 Gmail threads. Every connected or readable source gets its own count. Shopify orders still appear in the list, with a dash for the count and the label "not connected."